Prompt caching on Claude Opus 4.7 has three prices, each per million tokens (MTok). A 5-minute cache write costs $6.25 / MTok, a 1-hour cache write costs $10 / MTok, and a cache read costs $0.50 / MTok. The read price equals 10% of the $5 / MTok base input price of Claude Opus 4.7. That percentage differs by model, so it should not be assumed for other Claude models.